**Seeing your MCP server's address as claude.ai sees it**

A hostname can resolve to one address inside your network and another outside it, which is known as split-horizon DNS. Because claude.ai reaches an MCP (Model Context Protocol) connector from Anthropic's servers over the public internet, the outside answer is the one that counts, and it has to be globally routable. To see that answer, move to a network other than your own and query the hostname:

```bash
dig +short your-server.example.com
```

In the Claude connector diagnostic checklist, this step is called public DNS resolution.